**Hook events for multi-agent workflows in Claude Code**

Developers writing hooks for workflows that involve multiple agents received two new events to attach them to on February 6, 2026, in Claude Code 2.1.33. One name refers to an idle teammate and the other to a completed task. Written exactly, the events are `TeammateIdle` and `TaskCompleted`.